**What is the "registration" in `registration_pending`? I never registered for anything.**

It refers to a step that the server performs, not you. After the Plugins API stores an upload's files, the server registers the new version's skills with claude.ai, and that registration is what lets members use them. A `503` with `error_code: "registration_pending"` tells you that the files were stored but this step did not finish.

The error has one precondition: the plugin is not pinned. A plugin becomes pinned when its `served_version_id` is set to a chosen version, and an upload to a pinned plugin never returns `registration_pending`. For an unpinned plugin, uploading the same files once more runs the registration again.